Nobody types anything into the catalog-tagging service that a developer built for regional libraries. Librarians upload book records, a fixed pipeline sends them to Claude, and subject tags come back. The developer wants to offer the libraries handling in which nothing is retained, and he has blocked out two weeks for accepting Anthropic's terms and vetting each library.

One question comes before that work. Anthropic requires accepted terms and eligibility checks when zero data retention (ZDR) is offered to end customers, here the libraries, in promptable offerings. When the people using a product can't direct or prompt the model, the first move is to check whether the company needs the terms.

That check is not an automatic exemption. The developer should settle it first and then plan the project around the result.